# Code review: a Managed Agents webhook route keyed on the wrong IDs

The change under review is part of a Python Flask route that receives Managed Agents webhooks from Claude Platform. The variable `event` comes from the Anthropic SDK's `client.beta.webhooks.unwrap()`, while `seen` and `notify_user` are application code.

```python
if event.data.id in seen:
    return "", 204
seen.add(event.data.id)

if event.data.type == "session.status_idled":
    session = client.beta.sessions.retrieve(event.data.id)
    notify_user(session)
return "", 204
```

**Comment 1: the duplicate check uses a resource ID.** A `session.status_idled` payload has `type`, `id`, `session_id`, `organization_id` and `workspace_id` inside `data`, and there `id` is a session identifier like `session_01XYZ...`. Keying on it means that the second time this session goes idle, a real new event is dropped. The outer `id` is the right key: it is assigned per event rather than per delivery, and retries reuse it.

**Comment 2: the lookup relies on a deprecated field.** `data.id` is deprecated. Retrieve the session with `data.session_id`, the field named for the resource.

**What is already correct.** The route follows the expected shape: switch on `data.type`, fetch the resource for its current state, then respond with a 2xx.

Suggested revision:

```python
if event.id in seen:
    return "", 204
seen.add(event.id)

data = event.data
if data.type == "session.status_idled":
    session = client.beta.sessions.retrieve(data.session_id)
    notify_user(session)
return "", 204
```